**What was published for MCP tunnels on December 15, 2026**

On December 15, 2026, the reference Docker Compose file for Claude Enterprise MCP tunnels had its first published release, and so did Helm chart 3. Both belonged to the same release of the tunnel stack. Since these releases take their names from the Helm chart version, and the chart `tunnel` shipped at `3.0.0`, the release is listed as 3.0.0.